**Four computer actions in one turn, second one failed. What goes in each of the four results?**

With `computer_toolset_20260801`, several `tool_use` blocks in one response form a batch action, and all four need answers in your next Messages API request:

- Action 1 succeeded, so return its normal result.
- Action 2 gets `is_error: true` and a text description of what went wrong.
- Actions 3 and 4 aren't run. Each gets `is_error: true` with exactly the text shown here:

```json
{
  "type": "tool_result",
  "tool_use_id": "toolu_01Xf5W1sD8Q9aBcJ7kLmN2pQ",
  "toolset_name": "computer",
  "is_error": true,
  "content": "Not executed: an earlier computer action in this turn failed."
}
```

The model, for example Claude Opus 5.6, reads which actions succeeded, failed or were skipped, and replans on its next turn. Don't carry this wording over to the browser use tool, which has its own halt text.